`repositories` (write access) and `read_only_repositories` (read-only access) on a Claude Tag Bundle can be changed from two places: the Claude Tag API, in beta for Claude Enterprise organizations only, and claude.ai. Neither place outranks the other. Since the lists can't be locked against claude.ai edits, whichever change comes later wins. An API update replaces each GitHub repository list that it sends, so it also removes a repository that a person added in claude.ai after the list was read, if the request leaves that repository out.